**Finding SDK types for adding or removing Claude tools between turns**

A developer looking for typed versions of the blocks that alter a conversation's tool set should look at the beta side of the Claude SDKs. Mid-conversation tool changes are still in beta, and both `tool_removal` and `tool_addition` are typed there. This Python call to Claude Opus 5.6 surfaces a tool already declared in `tools`:

```python
client.beta.messages.create(
    model="claude-opus-5-6", max_tokens=1024,
    betas=["mid-conversation-tool-changes-2026-07-01"],
    tools=tools,
    messages=messages + [{"role": "system", "content": [
        {"type": "tool_addition",
         "tool": {"type": "tool_reference", "name": "get_forecast"}},
    ]}],
)
```

The namespace that holds the types is `client.beta.messages`.